**Troubleshooting: sessions work, but memory store calls return 400**

When agent and session requests to Claude Managed Agents (beta) succeed while memory store requests fail with status 400, the outgoing `anthropic-beta` header is worth checking. One possible cause is that the request carries two beta values, for example because a wrapper adds `managed-agents-2026-04-01` to a request that already has the memory value. Memory store endpoints reject that combination. The fix is to drop the Managed Agents value from those requests and keep only `agent-memory-2026-07-22`, which the SDK already supplies for `client.beta.memory_stores.*`.